Not wanting to wait for the agency rollout, a grants specialist named Kenji downloads the Claude Desktop package to his work laptop and runs it. The install fails, and he opens a help desk ticket. His Windows account is a standard user account.

This failure is expected. The Claude Desktop `.msix` package registers a Windows service that Cowork, the app's agentic workspace, relies on. Because of that service, an install run by a standard user fails, and anyone installing the package personally must be a local administrator. In a Claude for Government deployment, the help desk can resolve Kenji's ticket by having a management system such as Intune or Configuration Manager provision the package for all users from the system account, or by having a local administrator provision it from an elevated PowerShell session.